**Who decides how far to trust Luminance or Kira results when using the claude-for-legal handoff skill?**

The decision doesn't belong to the skill. The ai-tool-handoff skill, in the corporate-legal plugin of Anthropic's claude-for-legal repository, applies a trust level but does not choose it. The trust level, which can be use as-is, spot-check, or full re-review, is stored in the practice profile at `~/.claude/plugins/config/claude-for-legal/corporate-legal/CLAUDE.md`. It is set at cold-start, the plugin's first-run setup begun with `/corporate-legal:cold-start-interview`, based on the team's experience with the tool.